**An HTTP client that emits one header per beta**

Suppose an HTTP client writes a separate header line for each beta (experimental feature) it enables: one for `feature1`, one for `feature2` and one for `feature3`. Against the Claude API all three are read, exactly as if they had been joined with commas. Pointed at Claude Models on Google Cloud (Google managed), the same client loses betas, since only one of those headers is honored there. The layout that works in both places is a single comma-separated header:

```http
anthropic-beta: feature1,feature2,feature3
```